The intake form is one of the handoff contracts in the claude-for-manufacturing plugin, which lives in the GitHub repository anthropics/claude-plugins-official. A handoff contract defines the shape that one skill emits and another consumes. For the intake form, the emitting skill is `customer-inquiry-intake` and the consuming skill is `quote-build`. The form belongs to chain 1, the sequence that runs from an RFQ (request for quote) to a quote, and it stands at contract version 7.